**Design rationale: why our shared `deny()` helper for Claude agents lives inside the tool**

Our services in Java, PHP, Python and Go all use the Claude SDK tool runner (beta), which executes tool functions automatically and yields each assistant message before the tools run. We wanted one internal helper that blocks a deployment tool outside release hours. The first idea was to build it on take-overs, in which loop code sends the assistant message and a `tool_result` for every call itself. The four SDKs don't give the same guarantee.

| SDK | Loop-level call | Function stopped? |
|---|---|---|
| Java | `runner.setNextParams(...)` | Yes, with no condition listed |
| PHP | `$runner->pushMessages(...)` with two turns | Only with a `tool_result` for every call |
| Python | `runner.append_messages(message, tool_results)` | No |
| Go | none (`AppendMessages` doesn't take over) | No |

Java stands alone among all the SDKs: Ruby's take-over also stops the function but escapes `max_iterations`, and TypeScript shares PHP's condition. In PHP the complete call is:

```php
$runner->pushMessages(['role' => 'assistant', 'content' => $message->content],
                      ['role' => 'user', 'content' => $toolResults]);
```

Omitting the second argument would let a deployment go through. Python can stop the function with `break`, but that abandons the loop with the call pending and requires `runner.close()` beforehand. Go leaves only the tool's handler.

*Decision.* Each tool's run function calls `deny()` first and returns a "user declined" result in place of executing. That placement works in every SDK with a runner. A service that later needs a person to approve calls should move to the manual loop, which is the recommended route for human-in-the-loop approval.